**Writing a runbook for retiring one install of a Claude Enterprise MCP tunnel. At what point is it OK to start the destructive steps?**

After three preparatory steps. The full sequence is:

1. Record which installs share the certificate authority (CA).
2. Move the CA, if you're removing a first Docker Compose host and keeping added hosts that use its certificate.
3. Confirm that a remaining install serves tool calls.
4. Stop the departing install.
5. Have an Owner revoke its tokens.
6. Have its CA revoked, if nothing else uses it.
7. Delete its credentials.

One conditional item follows step 7: when another install shares the departing install's connect token, keep that token through step 5 and replace it on the other install at the very end. For the tunnel's last install, remove the tunnel instead.